Storing one million prompt tokens for reuse costs $4 on Claude Sonnet 5.6 with the 1-hour option or $2.50 with the 5-minute option, compared with $2 for sending them as ordinary input. Each later read of that million tokens from the cache costs $0.10 on this model. These rates are the cache write and cache read prices of prompt caching for Sonnet 5.6.